The project `condition` is a scoping control for Anthropic federation rules that serve Google Kubernetes Engine (GKE) workloads. A federation rule determines which Google identity tokens Workload Identity Federation (WIF) will exchange for Claude API access tokens, and this expression confines the rule to the nodes of one Google Cloud project:

```text
claims.google.compute_engine.project_id == "my-project"
```

It is meant for identity tokens that were requested with `format=full`. Replace `my-project` with the real project ID, and keep it alongside an exact `claims.sub`, a pinned `claims.email` and a pinned `audience`.